**Found a secret starting with `sk-ant-api01-` in our vault, labeled "compliance". What is it and what does it cover?**

That prefix matches a Compliance Access Key for the Claude Compliance API. This key type is created on the API settings page in claude.ai, which you reach through **API** under **Organization settings**.

It works with all Compliance API endpoints except parts of the Safety Cases API. The key type is used for:

- the Activity Feed
- chats, files and projects
- sessions in apps such as Cowork and Claude Code
- users
- organization metadata and organization settings

What your particular key can reach was set when it was created, by the scopes selected and the organizations it covers. Treat it like a production database credential and keep it in a secrets manager.